**I keep seeing the name MindMeister and I've honestly never used it. What is it, and has it been around long?**

MindMeister is a mind mapping tool. In its listing on the Claude marketplace, MindMeister calls itself "the refreshingly simple mind map tool to explore ideas and visualize information." It sums up what users do with their maps as "Map them, store them, share them," meaning that maps are created in the tool, kept there, and passed along to other people. On its history, MindMeister says it has been "trusted by millions since 2007." That date and the user figure are MindMeister's own claims about itself, made in its marketplace description.